**Context window sizes on paid Claude plans**

Claude's context window, the amount of information it can work with in one chat, varies in size with the model you use. On paid plans, the newest models support up to a 1M token context window, and other models support 500K or 200K tokens. Part of the window is always set aside for Claude's response. As a result, the longest possible conversation is slightly smaller than the full window.